Checking channel readiness profile by profile is one of the Sender Profile tasks that Claude can perform through the Sent connector, according to the connector's listing. The listing says the same feature covers creating, listing, viewing, updating and deleting an organization's Sender Profiles, while the place to submit required documents is the Sent dashboard. Among the tools shown for Sent are `sender_profiles.get` and `sender_profiles.list`.